CMEK scope, meaning what a single customer-managed encryption key protects, is set by the Anthropic product you use.

- On Claude Platform, Claude Platform on AWS, and Claude Models on Google Cloud (Anthropic managed), a key protects a workspace, and the same key can serve several workspaces.
- On Claude Enterprise, a key protects the entire organization, and the organization can have only one key.

The product also determines which kinds of data the key protects.